**Q: I found `ant auth print-credentials` in a teammate's runbook for Claude Console administration. What does it output, and is there any point in running it twice?**

With `--profile admin --access-token`, it prints the access token held by the `ant` CLI profile named `admin`, the separate profile used for a sign-in with the `org:admin` scope. The runbook most likely wraps it in command substitution so that the output lands in an environment variable:

```bash
export ANTHROPIC_AUTH_TOKEN=$(ant auth print-credentials \
  --profile admin --access-token)
```

A second run is useful because the token is short-lived. If the earlier one has expired, the command gets a new token, and the `export` stores it. For the SDK and the CLI to use the exported value, `ANTHROPIC_API_KEY` must be unset in that shell.